Does It Make Sense?, a Claude marketplace plugin by Lex from SigmaStudioz, does three things according to its listing. It explains an existing build. It traces the build's actual behavior back to the end goal. It then recommends refinements that are backed by evidence and stay within scope. These are the listing's claims about the plugin.